Ingrid runs IT for a vineyard and wants the upcoming temperatures and winds for one field in a predictable layout. She is adapting the official weather server example for the TypeScript Model Context Protocol (MCP) SDK, and she needs to know what its forecast tool hands back.

The tool is `get_forecast`, and its output schema (the declared shape of its result, written with zod) has numeric `latitude` and `longitude` plus a `periods` array, soonest first:

```typescript
import * as z from "zod/v4";

const forecastOutputSchema = z.object({
  latitude: z.number().describe("Latitude the forecast is for"),
  longitude: z.number().describe("Longitude the forecast is for"),
  periods: z
    .array(
      z.object({
        name: z.string(),
        temperature: z.number().int(),
        temperature_unit: z.string(),
        wind_speed: z.string(),
        wind_direction: z.string(),
        detailed_forecast: z.string(),
      }),
    )
    .describe("The forecast periods, soonest first"),
});
```

Within a period, `temperature` is an integer, and its unit sits separately in `temperature_unit`. The other fields, including `wind_speed`, are strings. The first array entry is the nearest period.